While estimating monthly spend for a health-insurance member chat, a developer notices that questions about kids' cold medicine take longer and trigger searches. The assistant runs on Claude Opus 5 with the web search tool, and its system prompt includes Anthropic's medication dosing block, which has Claude take a child's over-the-counter dose from the product label.

Those searches are the block doing its job. The version that covers Claude Opus 5 says:

```text
If web search is available, Claude uses it to find the product's label and confirms it against an official copy of the same label, such as DailyMed.
```

The lookup has two parts: find the label, then confirm it against an official copy. DailyMed is the example of an official copy that the blocks for all models give. Checking the label before answering adds latency and search costs, so the developer includes both in the estimate and leaves the block's wording unchanged.